**Retiring an issuer that is no longer used**

Henrik handles IT operations at a publishing house. His team has stopped using one of the identity issuers registered in its Claude organization, and he wants to know which request retires it.

The operation he needs in the Claude platform's beta organization API is Archive Federation Issuer. It is a **POST** request to the issuer's path with `/archive` appended:

```
POST /v1/organizations/federation_issuers/{federation_issuer_id}/archive
```

Henrik replaces `{federation_issuer_id}` with the ID of the issuer he is retiring. The suffix matters, because a POST to `/v1/organizations/federation_issuers/{federation_issuer_id}` without `/archive` is a different operation, Update Federation Issuer.

To make the call, Henrik needs an OAuth access token with the `org:admin` scope, from `ant auth login --scope org:admin` or a workload identity federation rule. The endpoint does not accept Admin API keys.